**`google-managed-data-controls-2026-09-01`**

`google-managed-data-controls-2026-09-01` is the beta value for the Claude API's Get Google-Managed Project Data Controls endpoint, which reads a Google Cloud project's encryption keys and storage buckets for Claude on Google Cloud's Agent Platform. Because the endpoint is in beta, requests must send this value in the `anthropic-beta` header. The `anthropic-version` header is optional on this endpoint.

```http
GET /v1/organizations/providers/google/projects/123456789012/data_controls
anthropic-beta: google-managed-data-controls-2026-09-01
```